A public library offers its catalogue assistant two ways: a touchscreen kiosk and a spoken version for the children's floor. Both run on the Claude API, and both fall silent while Claude thinks or calls the catalogue lookup tool.

The silence can be filled from either side. On the API side, the `display` field on the thinking configuration decides what streams while the model thinks, such as a readable summary or the progress notes that some models write between tool calls. On the application side, no API setting is involved. The kiosk can show a status line naming the current tool, for example "Searching the catalogue". The voice version can speak a short holding phrase, such as "Let me look that up", at the moment a tool call starts. Either route is measured by the time until the visitor first gets anything.